# Self-test: Agent Skill risk levels, credentials and scan results

These exercises are for enterprise admins who approve Agent Skills, directories of instructions and optional scripts for Claude. "High" and "Medium" are concern levels in the enterprise risk tier assessment applied before deployment.

**1. A Skill directory holds `SKILL.md` and `convert.js`. Which indicator applies?**
Code execution applies, at High. Any `*.py`, `*.sh` or `*.js` script in the directory counts, because scripts run with full environment access.

**2. The same script contains a `fetch` call to an API endpoint. Does that add a finding?**
It adds a second High finding. URLs, API endpoints and `fetch`, `curl` or `requests` calls are network access patterns, a potential route for data exfiltration.

**3. A token for that endpoint is pasted into the script. Where is it exposed?**
It is exposed in Git history and in the context window, which is why hardcoded API keys, tokens and passwords are rated High.

**4. What is the fix for the token?**
Remove it from the Skill and provide it through an environment variable or a secure credential store. Credentials never belong in Skill content, and reviewers verify that none are hardcoded.

**5. A Claude Enterprise organization has Skill content scanning on for claude.ai and Claude Cowork. A member uploads the Skill in claude.ai, and the scan is still running. Can it be used?**
No. A Skill stays blocked while its scan is incomplete, and a Skill that fails is blocked as well. One that passes with a warning remains usable behind a caution notice.

**6. The scan fails. Who might allow the Skill anyway?**
Organization owners can allow some failed Skills, as can members whose custom role can manage **Libraries**.